Some requests to a nurse-rostering planner are trivial swaps, and others are tangled puzzles with a dozen constraints. Its developer keeps a table of hand-picked reasoning allowances, one per request type, left over from an earlier Claude model. She is now moving to Claude Opus 4.8.

Her table belongs to extended thinking, the manual `budget_tokens` mode on earlier models. Claude Opus 4.8 supports adaptive thinking, where the model itself decides how much to think. The developer steers that decision through the effort parameter, which defaults to `high` for Claude Opus 4.8 on the Claude API.

One label matters if she compares models. Claude Opus 4.8 and Claude Haiku 5.5 are marked "Adaptive". Claude Opus 5.6, Claude Sonnet 5.6 and Claude Fable 5.2 are marked "Adaptive (always on)".